While writing onboarding instructions for clients, a technical writer at an architecture-drawing review service gets stuck. Her clients want only to stop their data being retained, and she can't find a form with that name for them to fill in.

End customers who apply to Anthropic for zero data retention (ZDR) from a vendor's enrollment link use the Enterprise Frontier Safeguards application. It sits under **Programs** in the Verification Portal at portal.anthropic.com. They complete it even when ZDR is the only thing they need. Her instructions can therefore tell each client's admin to open the enrollment link, go to **Programs**, and fill in the Enterprise Frontier Safeguards application, with a note that the name is expected and that this is the right form for a ZDR-only request.